`RefusalFallbackMiddleware` is a class in the Anthropic PHP SDK that retries refused `->beta->messages` calls on a fallback model from the client side. It is meant for providers without server-side fallback support. Where the provider does have that support, the beta `fallbacks` parameter does the job on the server. The middleware does not cover `MantleClient` or `Foundry\Client`, where the retry is written by hand.